A bookkeeper with an older Windows 10 PC saw a blue screen when she opened Claude Desktop. The next launch went fine, but her son, who codes on the same machine, found that the terminal in the Code tab no longer worked.

Both observations match a change in Claude Desktop v19.56994.1 (2026-12-22). That release improved starting on Windows 10 computers that show a blue screen when Claude opens. After one such blue screen, Claude starts in another way, which makes a repeat less likely. It lowers the chance of another blue screen without ruling one out.

The alternative start has a cost. While Claude is started that way, the Code tab's terminal doesn't work, and neither do `!` commands. On that PC, a dead terminal after a blue screen is the known side effect of this start.